# Worked Example: One Feature Through the Agentic SDLC

Anthropic's 2026 Agentic Coding Trends Report describes an eight-stage agentic software development lifecycle (SDLC), in which an AI agent executes and a human guides. The hypothetical feature here, a search filter for a web application, follows those stages with the durations the report gives.

1. **Express intent (minutes).** The engineer states what the filter should do.
2. **Agent understands (seconds).** The agent takes in the request.
3. **Agent implements (minutes).** The agent writes the code.
4. **Agent tests and documents (minutes).** The agent tests the filter and produces its documentation.
5. **Human review (minutes to hours).** The engineer evaluates the output.
6. **Deploy and ship (minutes).** The filter is released.
7. **Monitoring and observability (continuous).** The running feature is watched.
8. **Learn and iterate (ongoing).** Monitoring feeds directly back into rapid iteration.

A full agentic cycle, by the report's figures, takes hours to days, against weeks to months for the traditional SDLC. The traditional stages do not disappear. The report attributes the collapse in cycle time, from weeks to hours, to agent-driven implementation, automated testing and inline documentation.

The engineer in this example acts as what the report calls an orchestrator. It predicts that the primary human role becomes orchestrating agents that write code, evaluating their output, providing strategic direction, and ensuring that the system solves the right problems for the right stakeholders.

A clearly specified filter also fits what engineers say they use AI for: tasks that are easily verifiable, well-defined or repetitive. They report keeping high-level design decisions for themselves, along with anything that calls for organizational context or "taste."